**Prefix check: content is the only input**

The prefix check, which Claude models with preserved thinking (for example Claude Haiku 5.5) apply to thinking blocks sent back in a request, examines content alone. It confirms that `system`, `tools`, and earlier messages are as they were when each block was produced. Sessions, IDs, and users aren't considered. As a result, the same content passes whether it arrives as a continuation, as a fork of the conversation, or in a brand-new Claude API request.